On Monday, a graduate student talked through several journal articles with Claude while the articles were open in his browser. By Friday he is drafting a literature review and wonders whether that conversation still exists anywhere.

If he held it in the new Claude in Chrome side panel, it does. Anthropic's changelog says that browser conversations are saved to the user's history, and that what a person does in the panel lands there. This comes with a change Anthropic announced: the side panel is now a Claude Cowork session. The student's history is therefore the place to look for Monday's exchange. His plan matters, because at the announcement the new side panel was available on Ultra, Max, and Team plans and was still rolling out to Pro.